**Pairing session: where the cache marker goes in a Go agent**

*Two engineers are working on a service that uses the beta tool runner in the Claude Go SDK, the helper that executes tools and loops until Claude finishes.*

**Ines:** Our program never sees the tool results. It builds the runner and makes a single call.

```go
runner := client.Beta.Messages.NewToolRunner(
	[]anthropic.BetaTool{searchDocuments},
	anthropic.BetaToolRunnerParams{
		BetaMessageNewParams: anthropic.BetaMessageNewParams{
			Model:     anthropic.ModelClaudeOpus5_6,
			MaxTokens: 1024,
			Messages: []anthropic.BetaMessageParam{
				anthropic.NewBetaUserMessage(anthropic.NewBetaTextBlock("Summarize the API changelog")),
			},
		},
	},
)
finalMessage, err := runner.RunToCompletion(ctx)
```

**Tobias:** Right. It takes a slice of tools plus `BetaToolRunnerParams`, which holds the model, token limit and messages, and `RunToCompletion` carries the loop to the end. What do you want to change?

**Ines:** I want `cache_control` on the `tool_result` block so prompt caching covers it.

**Tobias:** That outer block isn't currently settable through the Go runner, and Java's runner is limited in the same way. Set it one level down. The handler you give `toolrunner.NewBetaToolFromJSONSchema`, after the name and description, returns a content union and an error. Its `OfText` member points to a text block with a `CacheControl` field.

```go
return anthropic.BetaToolResultBlockParamContentUnion{
	OfText: &anthropic.BetaTextBlockParam{
		Text:         fmt.Sprintf("Found 3 documents matching: %s", input.Query),
		CacheControl: anthropic.NewBetaCacheControlEphemeralParam(),
	},
}, nil
```

**Ines:** I remembered a literal with `type` set to `ephemeral`.

**Tobias:** You saw that in PHP or Ruby. PHP writes `'cache_control' => ['type' => 'ephemeral']`, and Ruby writes `block[:cache_control] = {type: "ephemeral"}`. Java uses a builder, `BetaCacheControlEphemeral.builder().build()`. Go has the constructor `anthropic.NewBetaCacheControlEphemeralParam()`.